**Should agents use Amazon Bedrock's own name for a model? Bedrock lists the new one under a different ID, and our self-hosted Claude Managed Agents server answers `model is not supported` on save.**

Leave the agent definition alone and map the model ID in the server's settings. Agents name models by their Claude API IDs, such as `claude-opus-5-6`, and the server translates the ID for the provider. With `inference.provider` set to `bedrock`, the server usually finds a model newer than its release in Bedrock's model list. When Bedrock lists that model under another ID, the server may not find it, and saving the agent fails with that error. Mapping the model ID fixes this case. Restart your servers after the change, then save the agent again.